A real estate comparison tool feeds property listings to Claude and asks for price, floor area and year built. The prompt ends with "Respond with JSON only." The JSON arrives, but the references back to the listings have mostly vanished, even though ordinary chat questions over the same listings come back well attributed.

The listings were sent through the Claude API as `search_result` blocks, which hold text with a source and title, and `citations` was set to `{"enabled": true}`. The likely cause is the output instruction. When a prompt restricts Claude to JSON alone, the response might include few citations or none at all.

Normally, Claude cites enabled search results automatically on the text blocks that use them, without any special wording. A developer who needs extracted structured data with a citation for each value should follow Anthropic's guidance titled "Get structured data with citations".